**Saving a device file by path with `sharepoint_upload_file` or `sharepoint_update_file`**

`sharepoint_upload_file` and `sharepoint_update_file`, tools of the local Microsoft 365 connector, accept a file's path in Claude Desktop 19.9903.0 or later. Claude Desktop then sends the content of that file, up to 7 MB, to SharePoint or OneDrive. Claude can name a file in the session's folders and, in a task, a file that the user attached. The method is unavailable in a HIPAA-ready organization on the Enterprise Admin Console and in Code sessions on an SSH host. A Code session in WSL needs Claude Desktop 20.24353.0 or later.